US-only inference on the Claude API, requested with `inference_geo: "us"`, is priced by model generation. For Claude 4.6 and later models, such as Claude Opus 5.6 and Claude Sonnet 4.6, the rate is 1.1x standard in all four token categories: input tokens, output tokens, cache writes and cache reads. Claude Haiku 5.5 charges higher prices for prompts over 100,000 tokens, and the 1.1x multiplier applies to those higher prices too. Models before Claude 4.6 don't support the parameter.